**Update Bundle Plugins: which sessions see the change**

Update Bundle Plugins takes effect for sessions that start after the update, and those use the Bundle's new plugin list. A session already in progress is treated differently by the Claude Tag API (beta, Claude Enterprise organizations only). It doesn't gain a plugin that the update added, and it might hold on to a plugin that the update removed.